**How do I open the Claude Console for just our staging workspace? I'd like a team to sign in and see nothing else.**

Claude Platform on AWS doesn't offer sign-in at that granularity. The IAM action involved, `aws-external-anthropic:AssumeConsole`, lets a principal sign in to the Claude Console from the Claude Platform on AWS service page in the AWS Console, using the federation flow. The resulting session covers the whole organization, not a single workspace.

The action also does not bind to a workspace ARN, so the statement granting it needs `Resource: "*"`; naming your staging workspace there won't work. Decide on the grant by asking whether this team may see and act on the entire organization. Give `AssumeConsole` only to principals for whom the answer is yes.